**Porting notes: the unthreaded fallback setting across Claude SDK languages**

Teams that run the same agent in several languages need one setting spelled correctly in each. It belongs to the SDK thread helper, which manages message threads (beta, header `message-threads-2026-08-12`): conversations that the Claude API stores so that later requests send only new messages.

When a continue request returns `thread_not_found`, the helper sends one replay on its own, a new create request with the full conversation. It omits the `cache_control` breakpoints of earlier turns from that request. It can, however, include a response that stopped with `schema_enforcement_failed`, and a replay is supposed to leave such a response out.

Sometimes the replay doesn't help, and the next continue request gets a 404 again. The API might be unable to store that conversation, for example because it is very large, and the fix is to send it without `thread`. The helper does so when it is created with `unsupported_request_behavior` set to `continue_unthreaded`. With any other configuration, it replays on every turn.

| SDK | Option | Value |
| --- | --- | --- |
| TypeScript | `unsupportedRequestBehavior` | `continue_unthreaded` |
| PHP | `unsupportedRequestBehavior` | `continue_unthreaded` |
| Java | `unsupportedRequestBehavior` | `CONTINUE_UNTHREADED` |
| Ruby | `unsupported_request_behavior` | `:continue_unthreaded` |
| C# | `UnsupportedRequestBehavior` | `ContinueUnthreaded` |
| Go | `UnsupportedRequestBehavior` | `BetaMessageThreadUnsupportedRequestBehaviorContinueUnthreaded` |

Java shares its option name with TypeScript and PHP but uses an uppercase value. C# and Go share an option name but not a value.